**Q: Our proxy logs show `X-Stainless-Read-Timeout` on requests from a Ruby app. Is something on our network injecting that?**

If the app uses the Anthropic Ruby SDK (anthropic-sdk-ruby), the SDK's own client is the likely origin. The client began sending the `X-Stainless-Read-Timeout` header in version 0.1.0-alpha.1, released on 2025-04-08. That release also gave the client configurable timeouts, so developers could set timeout values themselves. Both were client-level features of the April 2025 alpha, which means the header has been part of the Ruby SDK's history since well before the 1.x and 2.x versions.